**Customers who check the cellar first**

In a wine-pairing assistant on Claude Sonnet 5.5, some users leave to see which bottles they own. The developer wants a number: how frequent must these absences be before storing the context longer pays off?

The choice is between the prompt cache's 5-minute default and its 1-hour duration on the Claude API. From token counts, break-even is about 1 paused turn in 30 on Claude Sonnet 5.5 and Claude Opus 5.5, and prices put other models in the same range. The working rule of 1 in 20, for pauses between 5 minutes and an hour, leaves a margin above that.

On Sonnet 5.5, Anthropic measured about equal costs at 1 in 20, within run-to-run variation; at 1 in 10 the 5-minute setting cost 54% more. If only 1 or 2 gaps in 20 occur and none exceeds about half an hour, keep-alive requests that refresh the 5-minute cache beat the 1-hour duration.